Picture a classifier whose output limit was sized for a short label on a model that ran without thinking. On Claude Sonnet 5.6, thinking tokens draw from that same limit and are charged as output tokens, so the Messages API may return no text block at all. The limit in question is `max_tokens`, spelled `maxTokens` in Java and PHP and `MaxTokens` in C# and Go. Code can detect the situation by looking for `stop_reason: "max_tokens"`, which Python exposes like this:

```python
print(response.stop_reason)
```